A dashboard reading the session-level stream of a Claude Managed Agents (beta) session may show the primary thread's reply appearing incrementally, while tool use, tool results and MCP results never appear in partial form. Nothing from a child thread is previewed there either. This is expected behavior and not a fault in the client. Live previews, enabled per connection with `event_deltas[]`, are restricted to assistant text on the one thread that the connection reads.